**App path and web embed path follow different lifecycle rules**

Zoom Contact Center can be integrated through the Contact Center app path or the web embed path, and the lifecycle rules for the two are not the same. For that reason the channel target and integration mode get confirmed before anything else. Mobile SDK work needs two more verifications: native service lifecycle and listener registration order. This guidance opens the Zoom plugin's Contact Center Web preflight runbook (`RUNBOOK.md`) in Anthropic's knowledge-work-plugins GitHub repository.